The organizer of a monthly book club's online talks notices the audience thinning before the end. She asks a developer friend whether Zoom can report when each person drops out and whether any explanation comes with it.

Her friend points to `meeting.participant_left`, the Zoom WebSocket event triggered when a participant leaves a meeting. The partner-built Zoom plugin in Anthropic's knowledge-work-plugins repository shows, in its WebSockets event reference, a sample whose `payload.object` contains this nested `participant` object:

```json
"participant": {
  "id": "participant123",
  "user_name": "John Doe",
  "leave_time": "2024-01-25T10:45:00Z",
  "leave_reason": "left the meeting"
}
```

The four fields are `id`, `user_name`, `leave_time` and `leave_reason`. Collecting `leave_time` across attendees shows when departures cluster during a talk, and `leave_reason` carries a short text, which reads "left the meeting" in the sample.